**Describing and limiting MCP tool arguments in Python**

*I've been writing `if` checks at the top of my MCP tool to reject latitudes over 90. Is that the only way? And where do argument descriptions go?*

Both belong in the function signature. The Python MCP SDK (the weather server tutorial requires 2.4.0 or higher) reads descriptions and constraints from `Annotated` combined with Pydantic's `Field`. These parameter lines come from the tutorial's two tools:

```python
state: Annotated[str, Field(min_length=2, max_length=2, description="Two-letter US state code (e.g. CA, NY)")]

latitude: Annotated[float, Field(ge=-90, le=90, description="Latitude of the location")]
```

The first limits `state` to exactly two characters, and the second keeps `latitude` between -90 and 90. Such constraints become part of the tool's input schema, and the SDK rejects a call that breaks them before your code runs.